**`srvtoolu_...` versus `toolu_...` after a tool search**

An ID such as `srvtoolu_01ABC123` belongs to a `server_tool_use` block, Claude's call to the tool search tool in the Claude API (Claude 4.5 and later models). Anthropic's servers run that search, so a `tool_result` must never be returned for the ID, and the API rejects a request that includes one. An ID such as `toolu_01XYZ789` belongs to a `tool_use` block, Claude's call to a discovered tool. The developer's code runs that tool and answers with a `tool_result`, exactly as in standard tool use.